Caching did not absorb the expense of a growing tool list in Anthropic's August 19, 2026 triage test on Claude Sonnet 5. Prompt caching was on and none of the catalog tools was called, yet a run that cost $0.55 with 7 loaded definitions cost $1.02 with 502. A second configuration stayed between $0.55 and $0.56 at each size and saved 45% at 502 tools. It kept the agent's own two tools loaded and put the added definitions behind tool search with `defer_loading`.